A developer running Terraform by hand against the Claude API does not normally need to supply an API key. The beta Anthropic provider can authenticate with an interactive sign-in made through the `ant` command-line tool, and the command for it is `ant auth login`. Pipelines have their own recommended method, a Workload Identity Federation profile. Only when both the login and the federation profile are unworkable should Terraform fall back to an API key.